**An application that stops at startup after installing `anthropic` 1.x**

Startup code that builds its own HTTP client and shares it with the Claude API client worked on 0.x of the `anthropic` Python SDK, but on 1.x the constructor itself throws `TypeError` if that HTTP client comes from the old `httpx` library. Synchronous `httpx.Client` and asynchronous `httpx.AsyncClient` instances are both refused. The argument to inspect is `http_client=`, and the fix is to create its value with `httpx2`, the API-compatible fork used by 1.x.

```python
Anthropic(http_client=httpx.Client())    # TypeError on 1.x
Anthropic(http_client=httpx2.Client())   # accepted
```